Marketers, lawyers, analysts and account executives can delegate work to an agent on the desktop, much as developers do in the command line with Claude Code. Extending that same capability to the people at a company who are not developers is the role that Anthropic, in an article dated April 29, 2026, gives to Claude Cowork.